**`queued_notification` deliveries**

`queued_notification` is a `delivery` type in the Claude Compliance API's remote session messages response. It describes a notification placed in the session's notification queue, such as a pull-request comment. The entry appears whether or not the session has read the notification. `origin` says where the notification came from, for example `github_webhook`, and can be null. `queued_at` is the RFC 3339 time at which it was queued, as the server recorded it, and is null when the server recorded no time.